`zoom_commerce:read:subscription:admin` is the only granular OAuth scope listed for Zoom Commerce Subscription endpoints in the Zoom plugin's scopes reference. It covers five endpoints:

- getting subscription details for a given subscription number
- getting subscription changes/versions for a given subscription number
- getting paid subscriptions for a Zoom partner
- getting trial subscriptions for a Zoom partner
- getting trial details for an end customer by Zoom account number or trial ID

The Zoom plugin is a Claude plugin in anthropics/knowledge-work-plugins.